**`programs.efs` unexpectedly empty: re-read the profile first**

`programs.efs` carries a customer's Enterprise Frontier Safeguards (EFS) status on a Claude API user profile; C# and Go name it `Programs.Efs`. If you expected a status and see none, the first diagnostic step is another read. Retrieve the individual user profile, and leave off every beta whose name begins with `user-profiles-`. Some of those betas omit `programs` (`Programs` in C# and Go) from the response.